A moving company's dispatcher is happy for a Claude agent to read the truck schedule freely, but wants a say before it reassigns a crew. The developer was about to write one on/off switch covering every tool.

Permission policies in Claude Managed Agents are a finer instrument. There are three policy types:

- `always_allow`
- `always_ask`
- `auto`

Policies are configurable per tool, so the two actions need not share a setting. Reading the schedule suits `always_allow`, and reassigning a crew suits `always_ask`. There are policies on custom tools as well, which matters here because the company defines its dispatch tools itself.

The third type, `auto`, has three outcomes. A developer who picks it should plan for three possible results, not a simple yes or no.